**Sessions started from the desktop app need the network allowlist too**

Some of the designers on Tomás's team never open a terminal. They start Claude Code sessions from Claude Desktop, and Tomás wants the company's list of allowed outbound destinations to reach those sessions as well.

His company uses the Claude apps gateway, the self-hosted service that sits between Claude Code and the model provider. The key he needs is `parentSettingsBehavior`. With the value `"merge"`, it lets Claude Desktop deliver the gateway's egress allowlist to the Claude Code sessions it launches. It goes in the per-OS managed settings file, deployed through MDM or directly on disk, beside the two login keys:

```json
{
  "forceLoginMethod": "gateway",
  "forceLoginGatewayUrl": "https://claude-gateway.internal.example.com",
  "parentSettingsBehavior": "merge"
}
```

The two login keys control which screen and URL `/login` opens. `parentSettingsBehavior` handles the handoff from Claude Desktop.